**Accept connections from all network interfaces (Claude Code JetBrains plugin)**

**Accept connections from all network interfaces**, under **Settings → Tools → Claude Code [Beta] → Networking (Advanced)**, controls which interface the plugin's local `ide` MCP server binds to. Disabled, the server listens on `127.0.0.1` only and other hosts can't reach it. Enabled, the port is reachable from your local network, and session traffic and the auth token travel in cleartext when Claude Code connects over the network. The setting exists for cases where the CLI can't reach the IDE over loopback, such as WSL2 with default NAT networking or a remote-IDE setup.